On Friday evening, a data analyst closed her terminal after Claude Code reworked a reporting script. On Monday she notices that the totals are wrong, and she assumes her chance to undo the edit ended when she quit.

It didn't. Claude Code saves checkpoints, its restore points for the files Claude edits, together with the conversation. After she resumes Friday's session, she can still run `/rewind`, select the prompt that led to the rework, and choose **Restore code** to revert the file changes while keeping the conversation.

The snapshots don't last forever. Claude Code deletes a session's file snapshots in its retention sweep, by default about 30 days after the session last saved one. A weekend is well inside that period.